**Capping turns, running in the background, and starting with a first message**

Q: Three things I'd like from an agent defined in the Python Agent SDK: stop after a fixed number of turns, run without blocking, and kick itself off. Which fields do that?

A: `AgentDefinition` in `claude-agent-sdk` has an optional field for each:

- `maxTurns` is the largest number of agentic turns the agent takes before it stops.
- `background` makes the agent run as a non-blocking background task when it is invoked.
- `initialPrompt` is submitted automatically as the first user turn when the agent runs as the main thread agent.

```python
from claude_agent_sdk import AgentDefinition

agent = AgentDefinition(
    description="Reviews code changes",
    prompt="You are a code reviewer.",
    maxTurns=10,
    background=True,
)
```

Note the main-thread condition on `initialPrompt` before relying on it.